Allison Candido, Chief Technology Officer of Flatiron Health, gave a statement for Anthropic's healthcare solutions page about how Flatiron's researchers work with data. She said: "For the first time, our researchers can truly converse with our datasets - scrutinizing treatment patterns, understanding real-world disease trajectories, and generating novel insights that simply weren't accessible before." Her comment is one of the customer quotations on the page presenting Claude for healthcare.